`Could not resolve gateway host`, or another connection error for the address Claude Code shows, has two likely causes on a Claude for Government device. Either the address in the `forceLoginGatewayUrl` key of the managed settings is not the agency's gateway address, or the device cannot reach it. Correct the address, or restore the device's route to the gateway over HTTPS on port 443, then restart Claude Code. This applies to the command-line tool, which Claude for Government offers in early access.